**Self-test: true or false on tool-call batching with Claude Fable 5.1**

**1. Claude Fable 5.1 needs a special instruction before it will make parallel tool calls.**
False. A request such as "read these three logs," which names what to fetch, usually produces parallel calls. The gap appears in coding and computer-use loops (custom coding agents, bash-and-editor harnesses, computer use) when the task merely implies the next independent calls. There Claude Fable 5.1 might issue a single call each turn.

**2. One call per turn gives worse answers.**
False. Answer quality doesn't change. The price is paid elsewhere: each extra turn uses tokens, a round trip and wall-clock time.

**3. The batching nudge works only with a beta feature.**
False. The nudge is the sentence "First privately list what you need next; then request every item that doesn't depend on another's result in this one response." One delivery is a turn-scoped system message, a `role: "system"` entry with `clear_at: "next_user_message"` that requires the beta header `mid-conversation-system-clear-at-2026-08-21`. A loop without that beta puts the sentence in a text block in the same user message as the tool results, after the `tool_result` blocks.

**4. A loop that repeats a turn-scoped nudge should move one copy to the end of the history on each turn.**
False. Moving it means deleting the earlier copy, and deleting or rewriting a copy edits earlier turns, which invalidates the thinking blocks that came after it. The loop appends a fresh copy every turn and leaves the earlier ones unchanged.